`request_id` is the value to quote when contacting support about a failed call to the Claude Enterprise Spend Limits API. It is found in the response body, and the API's error responses use the standard Claude API error shape. A separate rule applies on the sending side: every request must carry the `anthropic-version` header. The SDK and the `ant` CLI add that header automatically, while a cURL request has to include it alongside `x-api-key`.